Error codes in the Claude Tag API arrive in `error.details.error_code`, and they don't form a fixed list: new ones might appear at any time, as might new values in several `type` fields. A client should store any value it doesn't recognize as a plain string and keep running. If the `error_code` itself is unfamiliar, the client handles the response according to its HTTP status. The Claude Tag API manages Claude Tag in Slack. It is in beta and open to Claude Enterprise organizations only.